**Only two of our people can't reach their Claude seats through Okta. Do I have to redo the mapping for the whole company?**

Start with those two accounts. The number of people affected tells you where an Okta SSO/SCIM email mismatch lives, on Enterprise plans and in Console organizations using SCIM provisioning.

When one or two people are affected, the issue is specific to their accounts. In Okta, go to Directory → People → [User] → Profile and compare the Login and Email field values. Differences between those fields produce mapping mismatches.

When most or all provisioned people are affected, you have a systemic attribute mapping problem, and the fix is in the SCIM attribute mapping of your identity provider (IdP), which here is Okta.